The `tres-erp-rule-suggestions` skill from the TRES Finance plugin is installed by copying its `SKILL.md` file into a Claude Code skills location. There are two choices, project level or user level, and in each case the directory is named `erp-rule-suggestions` and is first created with `mkdir -p`.

```bash
# Project-level
mkdir -p /path/to/project/.claude/skills/erp-rule-suggestions/
cp SKILL.md /path/to/project/.claude/skills/erp-rule-suggestions/

# Or user-level
mkdir -p ~/.claude/skills/erp-rule-suggestions/
cp SKILL.md ~/.claude/skills/erp-rule-suggestions/
```